After a deploy, a youth soccer league's scheduling agent starts cleanly and then accomplishes nothing. Navigation, clicks and typing are all refused. The TypeScript settings loader had found no approval handler and filled the gap with `null`:

```typescript
const browser = new MyBrowser(backend, {  // your driver class
  configs: { javascript_exec: { enabled: true } },
  confirm: null
});
```

The browser toolset in the Claude TypeScript SDK (beta, for models such as `claude-opus-5`) normally raises a configuration error when `javascript_exec` or `file_upload` is enabled without `confirm`, the function that approves each call. An explicit `confirm: null` is the exception: construction succeeds, and afterward the SDK refuses every call to any member, a member being one browser action.

The fix is a real function that returns `true` to run a call or `false` to refuse it. If scripts aren't needed, remove both the `javascript_exec` setting and the `confirm: null` line.